**I figured the Cookbook's Uber/Lyft example searches both complete 10-K filings in a single index. Correct?**

Not on either count. The Claude Cookbook SubQuestionQueryEngine recipe (March 1, 2024) builds a separate LlamaIndex `VectorStoreIndex` for each filing, and it indexes only the first 100 pages of each, although Lyft's has 238 pages and Uber's 307:

```python
from llama_index.core import VectorStoreIndex

lyft_index = VectorStoreIndex.from_documents(lyft_docs[:100])
uber_index = VectorStoreIndex.from_documents(uber_docs[:100])

lyft_engine = lyft_index.as_query_engine(similarity_top_k=5)
uber_engine = uber_index.as_query_engine(similarity_top_k=5)
```

In this Python code, `lyft_docs` and `uber_docs` are the pages loaded from each PDF. Both indexes become query engines with `similarity_top_k=5`.